**Q: Is the EFS setup for our customers something we repeat per customer, and can I do the steps in whatever order suits my week?**

No on both counts. A company that offers Enterprise Frontier Safeguards (EFS) to its customers on Claude Platform prepares its organization a single time. That preparation consists of accepting the EFS terms, connecting a storage bucket, and creating the workspaces that will carry customer traffic. Keep to the sequence, because some of the settings along the way can't be undone once you make them. These steps apply to Claude Platform only. Offering EFS on Amazon Bedrock has its own separate procedure, and for any other platform you start by checking where EFS is available.